Finding a slot when three interviewers are all available is the goal of Kenji's recruiting scheduler, and he also wants its interface to match the colors used in Zoom Calendar. He searches for a permission with "free" or "busy" in its name and finds none beside the endpoint.

The Zoom plugin in Anthropic's knowledge-work-plugins repository explains this in its granular scopes reference, which pairs Zoom API endpoints with OAuth scopes, the permissions an app requests. Querying freebusy information (when calendars are open or occupied) for a set of calendars uses the same scopes as listing events: `calendar:read:list_events` or `calendar:read:list_events:admin`. Because Kenji's scheduler already lists events, the availability query shares that scope. Colors are handled separately. Getting the color definitions for calendars and events is listed with `calendar:read:color` or `calendar:read:color:admin`.